The help desk at an architecture practice gets three tickets in one morning. Staff say Claude no longer asks them to pick between two ways of working. Priya, the IT lead, is sure that nobody on her team touched a setting, and she wants to know what happened.

Anthropic turned unified Claude on by default for eligible existing Claude Enterprise organizations whose admins had not turned it on or off. Unified Claude brings chat and Claude Cowork together, so members stop choosing between them. An eligible organization that left the setting alone, as Priya's did, is the case the new default covers.

A friend at another company might see no change at all. Organizations with HIPAA, customer-managed encryption keys, or zero data retention for Claude Code kept their current experience when the default changed.